**Case study: one company certificate authority, four self-hosted Claude Managed Agents deployments**

A company's SMTP server offers STARTTLS with a certificate issued by the company's own certificate authority. Four deployments of self-hosted Claude Managed Agents will send risk detection email through it. Each needs a direct route to the SMTP server on port 587, unless another port is set, and each must trust that authority. The work depends on the platform and on whether a trusted certificate location already exists.

**Deployment A: Docker Compose, `SSL_CERT_FILE` present in `.env`.** The team adds the certificate to the file that the variable names.

**Deployment B: Docker Compose, no `SSL_CERT_FILE`.** The team stores the certificate beside `docker-compose.yml` under the name `ca.pem` and runs `chmod go+r ca.pem`. It uncomments the mount to `/etc/cma-server/ca.pem`, repeats the mount in the `cma-server` service's own `volumes:` list if there is one, and writes `SSL_CERT_FILE=/etc/cma-server/ca.pem` in `.env`. This deployment carries a recurring duty: each upgrade means copying `ca.pem` and making the `docker-compose.yml` edits again before the new stack is started.

**Deployment C: Kubernetes, `server.trustedCA.configMapName` set.** The certificate joins `ca.pem` in the ConfigMap already named there, because other connections can use that ConfigMap.

**Deployment D: Kubernetes, the value unset.** The team creates a ConfigMap and sets `server.trustedCA.configMapName` to `cma-trusted-ca`:

```bash
kubectl -n cma-server create configmap cma-trusted-ca --from-file=ca.pem
```

All four finish with a restart of the server.